`client.beta.sessions.events.stream` in the Anthropic Python SDK yields the events of a Claude Managed Agents session (beta), including consultations with the advisor, the more capable model that the agent asks for guidance mid-turn. A `session.thread_created` event whose `agent_name` is `anthropic.advisor` marks a new consultation, and `session_thread_id` holds its thread ID. The advice comes in an `agent.thread_message_received` event whose `from_agent_name` is `anthropic.advisor`. Here `session` is an existing session:

```python
BETAS = ["managed-agents-2026-04-01"]

with client.beta.sessions.events.stream(session.id, betas=BETAS) as stream:
    for ev in stream:
        if ev.type == "session.thread_created" and ev.agent_name == "anthropic.advisor":
            print("consulting advisor", ev.session_thread_id)
        elif ev.type == "agent.thread_message_received" and ev.from_agent_name == "anthropic.advisor":
            print(ev.content)
        elif ev.type == "session.status_idle":
            break
```